# Design note: where values live on a message thread in the Anthropic TypeScript SDK

A message thread (beta) takes values in two places: on the thread, at `client.beta.messages.thread(...)`, or on an individual call. Resuming a stopped reply, which needs `resumption` enabled and the `resumption-2026-10-08` beta, treats the two differently, so a multi-user service should settle the following points.

**What a resume inherits.** The params and `headers` of the call that stopped, credentials included, carry over to the resume. They are displaced only if you pass new ones, `update()` them, or change them with a tool runner's `setMessagesParams()`. New `headers` replace all of the stopped call's headers. The call's `fallback_credit_token` and its other request options, `signal` among them, are not inherited. The API rejects a resume that changes most params.

**Decision: credentials and MCP servers go on the thread.** This applies whenever `thread.toolRunner()` is used or a resume by hand is possible, since a runner that resumes a call sends the tool results without that call's values. Anything that stays per call is passed again after a failed call or a broken stream, and when passing a token or disabling resumption.

**Decision: one thread and one set of objects per user.** The SDK doesn't copy the objects it receives. Editing a shared object can alter later requests, automatic resumes included.

**Decision: clear the token before reusing `thread.params`.** A resumption token given to the thread must be passed again on a retry if the thread didn't keep the message. Otherwise it stays in `thread.params`, so code that reuses those params with other messages removes it first.